Needing a message's Transcript for more than 30 days means copying it out of the Case bucket into other storage. In Enterprise Frontier Safeguards (beta) on Amazon S3, these copies of the messages in a Safety Case, Anthropic's investigation request, last at most 30 days under `transcripts/flagged/`. The related files stay far longer: about 7 years (2,555 days) is the default for everything under `review-responses/`, `review-notices/` and `review-cases/`.